**Q: Some charts on a Claude Data dashboard a coworker sent me have a badge. What does it mean?**

The badge marks a chart built on a certified query. Certified queries, a beta feature of Claude Data, are the official queries your data team has approved, and Claude can reuse them when it builds new dashboards. A badged chart is therefore drawing on an approved query. To check a number, click it or open the data sidebar. The feature is on by default on Team plans and off by default on Enterprise plans.